**Q: I'm new to Zoom's API. What OAuth permission lets my app give a phone number to a Zoom Phone common area, and what about taking the number away again?**

Zoom expresses these permissions as granular scopes, which are colon-separated OAuth strings tied to particular endpoints. The partner-built Zoom plugin for Claude (anthropics/knowledge-work-plugins) keeps a reference of them, and it lists one scope for each direction. "Assign phone numbers to a common area" uses `phone:write:common_area_number:admin` or `phone:write:common_area_number:master`. "Unassign phone numbers from common area" uses `phone:delete:common_area_number:admin` or `phone:delete:common_area_number:master`. Both name the resource `common_area_number`, and only the action differs: `write` for assigning and `delete` for unassigning.